**Once the code execution tool is in my request, what makes Claude actually decide to use it?**

Claude first judges whether running code would help with the question. On the models that support the Claude API code execution tool, such as Claude Opus 5.6, code gets run when computation or file handling would benefit the request. Typical triggers are:

- Math that isn't trivial: large numbers, many steps, or results where precision matters
- Analyzing data, parsing files, or producing visualizations
- Executing an algorithm or a simulation
- An explicit instruction to "run," "compute," or "execute"

So a prompt asking for a chart of an uploaded CSV file fits the pattern, as does one that says to compute a value.